A developer on a recruiting platform finished an Agent Skill, a packaged set of instructions in `SKILL.md` that guides Claude in drafting job postings. He tried it once, on one model, with a prompt he made up, and now wants to hand it to five other teams.

One trial falls short of the testing a Skill should get before it is shared. The testing checks are these:

- Create at least three evaluations.
- Test with Haiku, Sonnet and Opus.
- Test with real usage scenarios.
- Incorporate team feedback, if applicable.

He writes three evaluations: an engineering role, a sales role and a rewrite of an existing posting. Each gets run on Haiku, Sonnet and Opus. Actual requests from recruiters serve as his real scenarios, and because he works on a team, he folds his colleagues' comments into the Skill before release.